**Q: How does Claude know when to quit writing?**

Claude checks three conditions after each token (chunk of text) it generates for an Anthropic API request, and uses them to decide whether to continue:

- **Max tokens reached:** has the output hit the limit you specified in the request?
- **Natural ending:** did Claude generate an end-of-sequence token, the marker that the response has finished naturally?
- **Stop sequence:** did it encounter a predefined stop phrase?

A response can therefore end because of your limit or a stop phrase rather than a natural finish. The Anthropic API's response includes a stop reason that tells you why generation ended, so your application can handle the different cases.